A developer at a small bakery-supply wholesaler is writing an order-summary tool that calls the Claude API with hand-built HTTP requests from a shell script. A colleague's prototype, written with one of Anthropic's client SDKs, never mentioned versions at all, so she wonders whether her script has to.

It does. Each request to the Claude API must carry the `anthropic-version` request header, which names the API version that the request is written against. Her colleague never saw it because Anthropic's client SDKs set the header automatically. A script that builds its own HTTP requests has no SDK doing that work, so she adds the header to every call:

```
anthropic-version: 2026-10-21
```

The value is a date that identifies a version, and `2026-10-21` is the latest one. If she later moves the tool to a client SDK, the SDK will send `anthropic-version` for her.